**Questions and Answers: Databricks Genie on the Claude Marketplace**

*What is the Databricks Genie connector?*

It is a listing on the Claude marketplace, titled Databricks Genie, that makes Genie available as an agentic analytics tool. The connection runs over MCP, the protocol through which the connector's tools are exposed to Claude.

*What purpose does the listing give for it?*

The stated aim is to ground an agent in Genie's trusted data insights. "Trusted" is the listing's own word, taken from its tagline: "Ground your agent in Genie's trusted data insights."

*How many tools does the connector offer, and what are they called?*

There are five. Four of the names begin with the `genie_` prefix: `genie_ask`, `genie_poll_response`, `genie_get_query_result` and `genie_cancel_response`. The fifth, `view_ask`, is the only one named differently.

*Does the connector display anything beyond a text answer?*

It can, under one condition. Where the client application supports MCP Apps, that client renders an interactive View, which appears inline.

*What appears in that View?*

The interactive View presents Genie's progress, Genie's visualizations and the results. A person using a client with MCP Apps support can therefore see how Genie is progressing as well as what it returns.

*Is the View promised for every client?*

No such promise is made. The Databricks Genie listing ties the interactive View to clients that support MCP Apps.